**Q: All I have is a fuzzy feeling that our onboarding loses people. My understanding is that write-spec can start from something that rough. Right?**

That's right. A vague idea is one of four starting inputs accepted by the write-spec skill in Anthropic's product-management plugin (anthropics/knowledge-work-plugins), and the skill's own example of one is "We should do something about onboarding drop-off". The other three are a feature name, such as "SSO support"; a problem statement, such as "Enterprise customers keep asking for centralized auth"; and a user request, such as "Users want to export their data as CSV". Any one of the four is an accepted starting point for a feature spec or product requirements document.